`e2e-tests/smoke.spec.ts` holds the harness-level end-to-end (E2E) tests of the archived Long-Horizon Coding Agent Demo, where the harness is the system that runs the coding agent. They are Playwright tests that verify the deployed preview URL is reachable. The repository's ONBOARDING.md guide gives this command for running them:

```bash
npm test:e2e
```

The file `playwright.config.staging.ts` is the Playwright configuration that points at the staging CloudFront URL.